Four engineers at a startup are responsible for five separate services, and their founder worries that whichever service gets attention, the others stall. He asks whether a small group can keep several moving at once.

Classmethod, a Japanese cloud integrator, said this became possible with Claude Code, an AI agentic coding tool. Its explanation, quoted in Anthropic's customer story, was: "Parallelization of thinking enables simultaneous progress on multiple projects."

According to the story, Classmethod's engineers handled multiple services concurrently and maintained focus while managing numerous tasks. The company achieved development structures that had previously been impossible with its team size. The story presented this multi-service development with small teams as a change that went beyond raw productivity metrics.